Drawing a 2x2 matrix, a four-quadrant grid, means first choosing its two axes. Ten common axis pairs, two for each of five industries (Technology/SaaS, Consumer/Retail, Financial Services, Healthcare and Industrial), are collected in a reference file that belongs to the Market Researcher agent plugin's competitive-analysis skill. That file is titled "Frameworks Reference" and is found at `plugins/agent-plugins/market-researcher/skills/competitive-analysis/references/frameworks.md` in anthropics/financial-services, the GitHub repository that Anthropic calls "Claude for Financial Services".